**We're adopting programmatic tool calling. Our loop appends a text note after the tool results. Does that habit carry over?**

Not for those turns. In the Claude API, the user message that returns tool results must hold only `tool_result` blocks in two situations:

- The turn used programmatic tool calling.
- The turn also called a server tool that has no result yet.

In either situation, send the results by themselves, keep the note, and add it to the next user message. Outside those two cases, a text block after the last `tool_result` is the normal place for words your user typed while Claude was working. Have the loop check the assistant turn for both conditions before it attaches any text.